Last month a drop in usage went unnoticed for three weeks, and Kenji, a product manager, wants a light routine to prevent a repeat. The metrics-review skill in Anthropic's product-management plugin describes one, the Weekly Metrics Check. It lasts 15-30 minutes, is attended by the product manager and maybe the engineering lead, and exists to catch issues quickly, monitor experiments and stay in touch with product health.

Kenji would review the current value and week-over-week change of the North Star metric (the one at the top of the metrics hierarchy), then notable movements in key L1 metrics, the health indicators such as activation and retention. Next come active experiments with their results and statistical significance, unexpected spikes or drops, and anything that triggered a monitoring alert. If something looks off, he investigates; otherwise he notes it and moves on.